A small film crew tracks location scouts on a shared calendar. Each entry must have a name, a start and an end, while invitees and repeats apply only now and then. The developer has been spelling out those rules in a long prompt paragraph.

A tool definition on the Claude API has a dedicated place for them. The `input_schema` is a JSON Schema object describing the arguments Claude should pass, and its `required` list names the mandatory ones. Properties missing from that list stay optional. For a `create_calendar_event` tool in Python:

```python
input_schema = {
    "type": "object",
    "properties": {
        "title": {"type": "string"},
        "start": {"type": "string", "format": "date-time"},
        "end": {"type": "string", "format": "date-time"},
        "attendees": {
            "type": "array",
            "items": {"type": "string", "format": "email"},
        },
        "recurrence": {
            "type": "object",
            "properties": {
                "frequency": {"enum": ["daily", "weekly", "monthly"]},
                "count": {"type": "integer", "minimum": 1},
            },
        },
    },
    "required": ["title", "start", "end"],
}
```

Here `attendees` and `recurrence` can be omitted.